`budget_tokens` has two possible ceilings in extended thinking, Claude Platform's deprecated `"enabled"` thinking type. By default the value must be less than `max_tokens`. With interleaving, where Claude thinks between tool calls through the `interleaved-thinking-2025-05-14` beta on a model such as Claude Opus 4.5, the ceiling becomes the model's context window. The reason is scope: a single budget then covers every thinking block of one assistant turn. Breaking either ceiling returns a 400 error.